**Where to host a verdict server while it is still being built**

A domain under your own control is the right home for an AI security server at every stage, including early tests. Forwarding a tunnel to an unfinished server is not a supported way to receive verdict requests from Claude Enterprise Inference hooks, the feature that asks that server to allow or deny content. The cause is Anthropic's network policy, which blocks reverse-tunnel hosts, the category that includes ngrok and services like it.